`data`, `has_more` and `next_page` are the three top-level fields in a response from the Claude Compliance API's List organization users endpoint, `GET /v1/compliance/organizations/{org_uuid}/users`. The `data` field is an array of member objects. The `has_more` field is a boolean that says whether more records exist beyond the current result set. The `next_page` field is either a string token for fetching the next page or null.

```json
{
  "data": [
    {
      "id": "user_01WxYzAbCdEfGhJkMnPqRsTu",
      "created_at": "2025-03-12T18:22:41.123456Z",
      "email": "jane.doe@example.com",
      "full_name": "Jane Doe",
      "organization_role": "admin"
    }
  ],
  "has_more": true,
  "next_page": "cGFnZV90b2tlbl9leGFtcGxlXzE3MzQ1Njc4OTA="
}
```